**Watching long file writes on Bedrock in AWS GovCloud**

Walter's team reaches Claude Code's models through Bedrock on AWS GovCloud. When he asked Claude to generate a very long configuration file, he could not follow the write while it was under way and kept wondering whether the session had stalled.

Claude Code 2.1.346, released December 11, 2026, changed this. On Bedrock on AWS GovCloud, long file writes are shown as they're made. The condition is that `ANTHROPIC_BEDROCK_BASE_URL` names the GovCloud host, so Walter checks that variable along with his version from `claude --version`.

If he wants to switch the live display off, he sets one environment variable before starting Claude Code:

```bash
export CLAUDE_CODE_ENABLE_FINE_GRAINED_TOOL_STREAMING=0
```

With the variable at `0`, the new behavior is turned off. Left alone, on 2.1.346 or later with the GovCloud host named, he sees the file appear as it is written.